Aiko opened Claude on her Windows laptop in a hotel before getting past the Wi-Fi sign-in page. Hours later, on the company network, `npm` commands that Claude runs in a task still skip the proxy.

Her company pins a PAC (proxy auto-configuration) script in Claude Desktop on 3P with `egressProxyPacUrl`, available in version 1.44121.1 or later. On macOS and Windows, the sandboxed shell, where task commands execute, gets its own copy of that script through a separate download when the sandbox starts. If the download fails or returns something other than a PAC script, such as a sign-in page, the shell connects directly.

For a pinned script, the download isn't tried again until the sandbox next starts. Once the script is reachable, Aiko quits and reopens Claude Desktop on that laptop.